After a two-hour panel discussion, a conference organizer wants short pieces of video to post during the following week. Some footage is the recording of the live event, some sits in storage, and one speaker's earlier talk is available only as a public link.

The Restream plugin for Claude accepts all three kinds of input. Its marketplace listing says it can turn event recordings, stored videos or public video URLs into shareable clips. It also says users can browse the generated clips and download them.

So the work has three parts: she creates clips from whichever video she chooses, looks through the results, and downloads the ones she wants to post. The plugin's tool list includes `create_user_clips_project` and `create_user_clip_download`. For the speaker's talk, the listing specifies public video URLs, which her link is.